The **Settings** tab of a Linked billing app (Claude Platform OAuth, beta) in the Claude Console holds the **Test users** list, under **Who can link**, and it treats additions and removals differently. After entering addresses with **Add**, you click **Save changes**. A removal is complete once you confirm it with **Remove**, with no save afterward. If the tab has unsaved changes, the Console blocks removal of a saved test user until you click **Save changes** or **Discard**. Removing someone also ends every connection to the app that they approved.